**Q: I explained how my MCP tool works in comments inside the function body. Claude reads the Python code, so it'll pick that up, won't it?**

Claude never sees the tool's Python code, so comments in the body don't reach it. What Claude gets is a tool definition that the MCP Python SDK builds from the function:

- The function name becomes `name`.
- The docstring becomes `description`.
- The type hints, such as `int` in `hour: int`, become the types in `inputSchema`, which lists the inputs Claude can send.

For a function called `find_available_rooms`, the definition includes `"name": "find_available_rooms"` and the docstring text as its description. Claude relies on the name, description and input schema to call the tool correctly, so make each one clear and move anything Claude must know into them.